**Q: Our repo's sandbox entries seem to work on my personal laptop but not on company machines. Same Claude Code project. Why would that be?**

A stricter setting on the company machines is a likely cause. Claude Code can ignore some sandbox entries and settings in a repository's settings files under either of two conditions:

- `allowManagedDomainsOnly`, the lock that limits allowed domains to entries from managed settings, is `true`.
- `sandbox.allowUnsandboxedCommands`, which governs Claude's retries outside the sandbox, is `false` in managed settings or in `--settings`.

Otherwise Claude Code merges the sandbox lists across the settings files a session loads, apart from locked and excluded sources. Ask whoever deploys your managed settings whether either condition holds, and check any `--settings` value used at launch.